**"The parameter is incorrect" after deploying Claude Desktop for Windows**

"The parameter is incorrect" is an error that can follow a deployment of Claude Desktop for Windows through an MDM (device management tool). It usually means that the in-app updater and the MDM have both registered the package, leaving duplicate entries under the Claude package family. The fix is to pick a single update owner: the MDM, with `disableAutoUpdates` set to `1`, or Claude Desktop, with that policy unset.